Whether an AI Catalog can point straight at a Model Context Protocol (MCP) Server Card, and how it would do so, was recorded on 2026-03-26 as a matter still under discussion. The parties are the external AI Card effort (github.com/Agent-Card/ai-card) and the MCP Server Card Working Group. The latter owes the AI Card effort a recommendation on interacting with MCP Server Cards.